Tomasz leads a tooling team that publishes several Claude Code slash commands to a marketplace. Before planning next quarter's improvements, he asks which numbers would be worth collecting about how the commands are used.

The plugin-dev plugin's command-development skill answers this in its marketplace-considerations reference, under usage analytics preparation. It suggests four things to track for improvement: the most common arguments, failure rates, average execution time and user satisfaction scores. It attaches three privacy-preserving conditions: no personally identifiable information, aggregate statistics only, and user opt-out respected. The reference records the plan as an HTML comment in the command's Markdown file:

```markdown
<!--
ANALYTICS NOTES:

Track for improvement:
- Most common arguments
- Failure rates
- Average execution time
- User satisfaction scores

Privacy-preserving:
- No personally identifiable information
- Aggregate statistics only
- User opt-out respected
-->
```